Bloodwork is a plugin listed in the Claude marketplace that brings a person's blood test results into Claude. According to its listing, the plugin shows every value against the range used by the person's own lab, shows how each value moved over time, and provides the reference for any marker, meaning any item that a blood test measures.